**New to this: why would I deliberately break my own Claude conversation during testing?**

A test earns trust once you have watched it fail. The Claude API's prefix check rejects a thinking block when content before it changed after Claude produced it. To confirm your test notices, run a session through your own code on a model with preserved thinking, such as `claude-sonnet-5-6`, use prompts that make Claude think, and change something on purpose, for example by adding a `system` prompt on the third request only.

For this step, send the header `anthropic-beta: thinking-binding-controls-2026-08-01` and this setting:

```json
{
  "thinking": {
    "type": "adaptive",
    "block_binding": {
      "prefix_mismatch_behavior": "drop_block"
    }
  }
}
```

With `"drop_block"`, the response's `input_transformations` array lists every invalid block instead of stopping at the first.